`github.com/anthropics/anthropic-sdk-go` is the GitHub repository of the Anthropic Go SDK, the library that Go applications use to call the Claude API. Feedback is welcome there: open an issue for a question, a bug or a suggestion. The Go package documentation is published separately, at `pkg.go.dev/github.com/anthropics/anthropic-sdk-go/v2`, an address that includes the `/v2` suffix of the module path.